Every few seconds, a second-hand marketplace sends a new listing to the Claude API along with the same long listing rulebook. To be safe, the developer asked for the rulebook to be stored for a full hour.

That setting only raises the bill. In Claude prompt caching, each read of a cached prefix refreshes its timer, so requests that share the prefix and start less than 5 minutes apart keep a 5-minute entry warm indefinitely. A cache write costs 1.25× the base input price with the 5-minute TTL (time to live) and 2× with the 1-hour TTL. With continuous traffic, the hour buys nothing except the doubled write price, and the 5-minute TTL is strictly cheaper. The same holds for agent loops whose turns generate in well under 5 minutes.

The fix is to remove `"ttl": "1h"` and use the default:

```json
"system": [
  {"type": "text", "text": "<listing rulebook>", "cache_control": {"type": "ephemeral"}}
]
```